Jamf, Zapier, HubSpot, and a $2 billion venture fund are the subjects of customer guides that Claude Academy references for a Claude Cowork rollout. Jamf reached 89% active usage in eight weeks with Claude Enterprise in AWS Marketplace. The venture fund made Claude Cowork its shared firm infrastructure. Zapier's guide shows how its marketing and engineering teams use Claude Cowork to delegate real work, and HubSpot's features product and marketing leaders on scaling Claude Cowork.